**If I give Claude Duet access to my wallet, could it go off and buy something without telling me?**

Claude Duet is designed to ask you before each purchase, and a payment also depends on a step that you take yourself. With Link, Stripe's digital wallet, Claude Duet can't pay until you approve the amount in the Link app. What you approve is the maximum amount for that purchase, and Claude Duet is designed not to submit the Link payment before you have done so. Link works only in Claude Duet, a research preview for Pro and Max plans in the US, with a US payment method.